`builtinBrowserClientCertificateHosts` is the Claude Desktop managed configuration key that lists the sites allowed to receive a client certificate from the built-in browser and preview panes. It arrived with a breaking change in v5.11492.0 (2026-11-12): certificates went only to listed sites, and any other site that required one stopped loading there. Behind a proxy that required a certificate, the list needed the proxy as `host:port`, or `*` if the proxy asked during each site's own connection. A device with no device management could not list any site.